**Frontify in Claude: an overview**

Frontify is one of the plugins listed in the Claude marketplace on claude.com. It connects Claude to the brand guidelines, assets and creative templates that are kept in Frontify. The listing's central idea is that brand knowledge stored in Frontify travels with the user, so it is available wherever that person is working in Claude.

The plugin's capabilities fall into two broad kinds of work. The first is finding and using material that already exists. A user asks in plain language, and the plugin searches brand guidelines, assets and templates. Beyond search, it can generate on-brand creative, and the listing names the starting point for that work as approved templates.

The second kind of work is adding and managing material. Through the plugin, a user can upload files and then sort them into folders or collections. Metadata can be applied to the files, and assets can be routed straight through review workflows.

Taken in order, these capabilities cover several stages of handling brand content from within Claude:

1. Search guidelines, assets and templates with a plain-language request.
2. Generate on-brand creative from an approved template.
3. Upload files and place them in folders or collections.
4. Apply metadata.
5. Send assets through a review workflow.

The marketplace listing sums up the plugin as "a faster, more governed way to create and manage your brand content." That phrase is the listing's own description. Its two verbs, create and manage, match the capabilities above, with template-based generation on one side and uploading, sorting, metadata and review on the other.